**Q: I'm putting together naming rules for our products before running copy through the brand-review skill in Anthropic's marketing plugin. What does it say those rules should cover?**

A: The brand-review skill, part of the marketing plugin in Anthropic's knowledge-work-plugins repository, lists five items for product and feature names under terminology management. The first is the official capitalization of each product name. The second is when to write the full product name and when shorthand will do. The third is whether "the" goes before a product name. The fourth is how versioning is handled in copy. The last covers trademark and registration symbols: when they are required and when to omit them. The skill names these as decisions to document and leaves the specific answers to each brand.